# `gen_ai.provider.name` on Claude spans

`gen_ai.provider.name` is a string attribute present on every OpenTelemetry span from the Claude API and the Anthropic SDK. It names the platform that serves the request and takes one of three values:

| Value | Platform |
| --- | --- |
| `aws.bedrock` | Amazon Bedrock, including Amazon Bedrock (`bedrock-mantle`) |
| `gcp.vertex_ai` | Claude Models on Google Cloud (Google managed) |
| `anthropic` | Everywhere else |